Projects that carry no risk tend to be incremental, so removing all risk is the wrong goal for a scientist choosing a problem. That reasoning leads to a different aim: give the risk a name, quantify it, and reduce it bit by bit through steady work. The view comes from the Risk Assessment and Assumption Analysis skill of the Bio-Research plugin in Anthropic's knowledge-work-plugins repository, which sums it up as "Don't avoid risk; befriend it."